**Steps to let a blocked skill or plugin version through**

To make a version usable after Claude Enterprise's skill and plugin security scan blocked it, an Owner, Primary Owner, or custom role holder with **Libraries** at **Can manage** does the following, after reading the files:

1. In **Organization settings**, open the **Plugins** page or the **Inventory** tab of **Plugins & skills** (claude.ai/admin-settings/skills?tab=inventory), then pick the item's row.
2. Use the banner's **Allow this update anyway…** for a waiting update, or **Allow anyway…** otherwise.
3. When **Allow this version anyway?** appears, confirm with **Allow anyway**.

Some results offer no such option.